# How to show local and remote video with the Zoom Video SDK for Web

These steps follow the video-rendering guide in the Zoom plugin for Claude. Use `attachVideo()` throughout. The method `renderVideo()` is deprecated, and the guide says never to call it.

**1. Create the client and join.** Call `ZoomVideo.createClient()`, and make sure you have joined the session before you fetch the media stream.

**2. Start and attach your own video.** Get the stream, start capturing, look up your own user ID, and attach. The awaited `attachVideo()` call hands back a video element, which you append to a container on the page.

```javascript
import ZoomVideo, { VideoQuality } from '@zoom/videosdk';

const client = ZoomVideo.createClient();
let stream;

async function startOwnVideo() {
  // Ensure you're joined first
  stream = client.getMediaStream();
  await stream.startVideo();
  const currentUser = client.getCurrentUserInfo();
  const videoElement = await stream.attachVideo(
    currentUser.userId,
    VideoQuality.Video_360P
  );
  document.getElementById('my-video-container').appendChild(videoElement);
}
```

**3. React to other participants.** Subscribe to the `peer-video-state-change` event. Its payload carries `action` and `userId`. An action of `'Start'` means that the remote user started video, so attach it and append the element to that user's container. An action of `'Stop'` means that the user stopped video, so detach it and empty the container.

```javascript
client.on('peer-video-state-change', async (payload) => {
  const { action, userId } = payload;

  if (action === 'Start') {
    const element = await stream.attachVideo(userId, VideoQuality.Video_360P);
    const container = document.getElementById(`video-${userId}`);
    if (container) {
      container.appendChild(element);
    }
  } else if (action === 'Stop') {
    await stream.detachVideo(userId);
    const container = document.getElementById(`video-${userId}`);
    if (container) {
      container.innerHTML = '';
    }
  }
});
```

Each remote container is found by an ID of the form `video-${userId}`, and the handler confirms that it exists before touching it.